A contributor is about to edit the unattended morning summary script for a merchant agent and wants to see how its behavior is checked before she changes anything. Her first question is where the tests are.

In Anthropic's commerce-agents repository, the scheduled digest is tested in `merchant-agent/runtime-messages-api/tests/test_scheduled_digest.py`. That is a different directory from the script itself, `merchant-agent/managed-agents/scheduled-digest/run_morning_digest.py`; the test file sits with the Messages API runtime, which is the runtime that the digest uses for its single `MerchantAgent` turn.

The test file runs `run_digest` against `commerce_common.testing.FakeClient`, a fake client from the repository's `commerce_common.testing` module. The contributor opens `test_scheduled_digest.py` to read how `run_digest` is exercised with that client, then makes her edit to the script.